**Q: `computer_20250124` with Claude Mythos 5.2: any cloud where that still runs?**

None. Claude Mythos 5.2 rejects the `computer_20250124` computer use tool on every platform, and the same is true of Claude Fable 5.2 and Claude Sonnet 5.5. Switching providers won't help. If you recall Amazon Bedrock being more lenient, that leniency applies to a different version, `computer_20251124`, which Bedrock still accepts for these three models. The two identifiers look alike, so read the date suffix carefully. The form to move to is the computer toolset, the generally available way to give Claude screenshots, mouse and keyboard: one `tools` entry, `{"type": "computer_toolset_20260801"}`, with no `name`, no display dimensions and no beta header.